**`client.Beta.UserProfiles.NewEnrollmentURL` (Anthropic Go SDK)**

`client.Beta.UserProfiles.NewEnrollmentURL` creates an enrollment URL for a user profile. The Anthropic Go SDK sends this beta call as POST /v1/user_profiles/{user_profile_id}/enrollment_url. It takes a `context.Context`, the `userProfileID` string and an `anthropic.BetaUserProfileNewEnrollmentURLParams` value, in that order, and it returns `*anthropic.BetaUserProfileEnrollmentURL` together with an `error`.

```go
client.Beta.UserProfiles.NewEnrollmentURL(ctx context.Context, userProfileID string, body anthropic.BetaUserProfileNewEnrollmentURLParams) (*anthropic.BetaUserProfileEnrollmentURL, error)
```